**Am I right that the Xero plugin for Claude has a separate tool for repeating invoices, apart from the regular invoice one?**

You are. The Xero plugin lists `get_repeating_invoices` as its own tool, alongside `get_invoices`. Two more tools sit in the same invoice and receivables area: `show_invoices_summary` and `get_aged_receivables`. That makes four tools for invoices and receivables (money owed to the business):

- `get_invoices`
- `show_invoices_summary`
- `get_repeating_invoices`
- `get_aged_receivables`

Note that `show_invoices_summary` begins with `show_`, while the other three begin with `get_`. Outstanding invoices are also among the items that the plugin's Claude marketplace listing says you can check directly from Claude.